Celeste owns a small advertising shop and wants a concrete picture of how AI agents with a boss might turn a client's request into a full campaign.

Anthropic's guide "Building Effective AI Agents" illustrates a hierarchical workflow with a hypothetical marketing agency. A client submits a brief with objectives, audience, budget, timeline and brand guidelines. A marketing director agent, the supervisor, analyzes it and creates a plan mapping tasks to specialists. The market research agent studies the audience and competitors, the creative design agent develops visual concepts, the copywriting agent produces messaging and ad copy, and the media planning agent recommends channels, budget allocation and timing. The director then synthesizes their outputs, resolves conflicts between their recommendations and prepares the integrated campaign proposal, which goes to the client.